**Q: I assumed bumping `anthropic` to 1.x in Python would also put me on the new Claude API version. Isn't that what the major bump is for?**

It isn't. The `anthropic` Python SDK 1.x sends API version `2023-06-01`. The release line that sends `2026-10-21` is 2.x.

These are two separate projects. Going from 0.x to 1.x is a small SDK step: deprecated surface is removed, `httpx2` replaces `httpx`, and Python 3.10 is the minimum. Going to 2.x is handled as an API-version migration of its own. If you intend to stay on `2023-06-01` with 1.x, a specifier such as `>=1,<2` keeps 2.x from being installed.